**Prefixed or bare organization identifiers**

Code that expects an `org_` prefix will not find one in the Claude Compliance API's effective organization settings response, which identifies the organization by plain UUID. Activity Feed, chat, and project records do carry the prefix, matching most other Anthropic APIs. In all these places the field is named `organization_id`. For chat and project records that field is deprecated, so read `organization_uuid` there.